Two days before a board meeting, a startup's chief operating officer is hunting for budget discussions in email, performance figures on SharePoint and a spreadsheet somewhere in OneDrive.

Claude can gather that background and turn it into meeting prep materials. Through the Microsoft 365 connector, found in Settings > Connectors in the Claude app, it searches email threads, SharePoint documents and OneDrive files, so she doesn't have to go through each system herself. She names the meeting, what to look for and the shape of the result: "For my Wednesday board meeting, search my emails and documents for budget discussions, Q3 performance data, and board questions sent ahead. Create a one-page brief: decisions they expect, questions raised in advance, key numbers needed, topics requiring more input."